Consider two custom-tool agents on the Claude Messages API. The first must catch failed tool results and reshape outputs before Claude sees them. It can stay on the beta SDK tool runner, whose hooks handle both error interception and result modification. The second must wait for a person to approve each `send_email` call, write its own logs, and run certain tools only under conditions it checks. Each of those three requirements points away from the runner, toward code that drives the request-and-tool cycle itself: the manual agentic loop.